**Q: I manage a big design team. My understanding is that anyone can alter a design system in Claude Design and there's no way to fix one as the standard. True?**

That is mistaken. For larger teams using Claude Design, an admin can approve one standard design system and lock down edits to it. A design system here is what Claude generates after analyzing your brand files and assets, such as logos, slide decks, screenshots and typography specs. Claude then builds with those components and checks its output against the system. Users can keep more than one design system, and admin approval is how a larger team settles on a single standard. Anthropic product designer Nate Parrott describes this control in his July 24, 2026 article about Claude Design.